Devon is writing a small internal wrapper for his company's admin tooling, and one function has to retire a team's space in the Claude organization. Before fixing the function's signature, he wants to know which inputs the call takes.

The call is Archive Workspace in the Claude API. It has a single path parameter, `workspace_id`, a string that says which Workspace to archive. It also accepts the header `anthropic-version`, a string that is optional.

```
POST /v1/organizations/workspaces/{workspace_id}/archive
anthropic-version: 2026-10-21
```

Devon therefore makes the Workspace ID a required string argument and places it in the path. He treats the version as an optional argument, and adds the `anthropic-version` header to the request when a caller supplies a value such as `2026-10-21`.